Players joining an amateur rowing club send sign-up messages in every imaginable style, and the club's PHP site has Claude pull out the details. The developer keeps a separate array of notes about each field, such as "age means years, between 0 and 150", and it keeps drifting away from the class it describes.

Structured outputs, the stable Claude Platform feature for getting JSON that follows a schema, lets the Claude PHP SDK hold those rules on the property itself. The tool is the `#[Constrained]` attribute (`Anthropic\Lib\Attributes\Constrained`), which takes named arguments:

```php
use Anthropic\Lib\Attributes\Constrained;
use Anthropic\Lib\Concerns\StructuredOutputModelTrait;
use Anthropic\Lib\Contracts\StructuredOutputModel;

class Rower implements StructuredOutputModel
{
    use StructuredOutputModelTrait;

    #[Constrained(description: 'Age in years', minimum: 0, maximum: 150)]
    public int $age;
}
```

The three arguments are handled differently. `description` goes to the API in the schema, while the SDK strips `minimum` and `maximum`, appends them to the description, and validates the response against them.